**Q: Why would a summary vanish from our EFS S3 bucket after about a month when the other files are kept for years?**

Summaries have shorter limits. In an Amazon S3 bucket used for customer-owned storage in Enterprise Frontier Safeguards (EFS, in beta), `ReviewExpiryDays` sets when Safety Case files and your team's responses expire, 2,555 days by default. A summary expires after 28 days whenever that comes sooner than `ReviewExpiryDays`.

The earlier version left behind is short-lived as well. A summary that is expired, replaced, or deleted stays as an earlier version for at most 3 days. Other files remain as an earlier version for the `ReviewExpiryDays` number of days again, so at the default they stay a further 2,555 days.